Claude Opus 5.6 and Claude Sonnet 5.6 are selected on the Claude Platform by a model ID, the string that identifies each model:

```
claude-opus-5-6
claude-sonnet-5-6
```

The first ID refers to Opus 5.6 and the second to Sonnet 5.6. Anthropic's changelog states that they carry the same input and output token prices as the 5.5 models, Claude Opus 5.5 and Claude Sonnet 5.5.